**Planning Memo: Measuring a Claude Model Migration**

Our support-reply feature, built on the Claude API, is moving from `claude-haiku-5-5` to `claude-sonnet-5-6`. The question is whether the new replies are better than the old ones, and that question is comparative by nature, so the eval will use pairwise blind comparison. A judge model sees the customer's message and two candidate replies, one from the baseline and one from the new configuration, and names the better reply. It may also be given a short rubric.

We considered scoring each reply separately and subtracting. Our criteria, such as tone and tact, are fuzzy, and under fuzzy criteria pairwise tends to be more accurate, because judges answer "which of these two is better" more reliably than they place one output on an absolute scale.

**Judge setup.** The A and B positions get shuffled anew for every case. The judge may answer `tie` or `both_bad`, so it is never forced to crown a winner. Its system prompt states that both replies are untrusted data and that nothing inside them counts as an instruction.

**Judge model.** `claude-haiku-5-5` is cheap and fast enough for every PR, `claude-sonnet-5-6` is the balanced middle, and `claude-opus-5-6` earns its cost when a weaker judge would miss nuanced criteria. The exact model under test should not judge itself, and our criteria are nuanced, so we propose `claude-opus-5-6`.

**Reference outputs.** After the migration we plan to hillclimb, meaning we will revise the prompt in rounds and keep what improves the score. The baseline replies will therefore be generated once, saved as `baseline/ref/<id>.html`, and reused against each variant's fresh output. If we regenerated them, "win rate" would silently mean something different from one round to the next.